**Sending one PHP call to a different workspace than the rest**

Picture a PHP service whose Claude API key isn't limited to a single workspace. Its client runs a middleware, a function that edits outgoing requests, which sets `anthropic-workspace-id` to a production workspace. A test job in the same service needs another workspace. The middleware can stay as it is, because a workspace named directly on the call overrides the client-wide header. The argument that does this in the Claude API PHP SDK is `workspaceID:` on `create()`. A service with no such middleware can rely on that argument alone by supplying it on every `create()` call.